**Design note: driving Claude Code managed settings from group membership**

An organization wants contractors and staff to receive different Claude Code managed settings. The automation touches people, groups, and settings, and each has its own scopes on an Enterprise Admin API key.

**People.** `read:members` lists and looks up members and invites, and reads roles with their permissions. That is enough to identify who belongs where. The design omits `write:members`, since the job never changes a role, removes a member, creates or withdraws an invite, or signs a member out everywhere (a beta capability).

**Groups.** `read:rbac_groups` shows existing groups and their members. `write:rbac_groups` creates the contractor group and adds or removes its members; it can also rename and delete groups.

**Settings.** The Claude Code Managed Settings API is in beta. Before changing anything, the job uses `read:claude_code_managed_settings` to check whether settings apply organization-wide or by group, the group order, each group's settings, and the defaults for everyone else. It then uses `write:claude_code_managed_settings` to switch to by-group mode, arrange the group order, and create the contractor group's settings. The same scope replaces and deletes group settings, and sets, replaces, and clears the defaults.

**Constraint.** The two managed settings scopes act only on the organization in which the key was created.

```text
read:members
read:rbac_groups
write:rbac_groups
read:claude_code_managed_settings
write:claude_code_managed_settings
```